**Q: Beta-test a plugin with our 12-person design group, nobody else. Which API calls? (Claude Enterprise Plugins API.)**

Two calls. Fetch the group's ID, which needs the `read:rbac_groups` scope:

```
GET /v1/organizations/rbac_groups
```

Then give that group its own installation setting, for example `auto_install`, using a key with `write:plugins`:

```
POST /v1/organizations/plugins/{plugin_id}/installation_settings/{target}
```

Here `{target}` is the group's ID, which starts with `rbac_group_`. An installation setting controls who can use an organization-owned plugin. Leave the organization-wide value at `not_available`; as long as it stays there, only the design group's members get the plugin. The Plugins API works for Claude Enterprise organizations only, not Claude Console ones or those with HIPAA readiness enabled.